While testing a meal-planning app that streams responses from Claude Sonnet 5.5, a developer notices the stream going still for several seconds just before a note like "Checked the pantry list, looking up recipes next" appears. Suspecting a dropped connection, she starts writing code that cancels the request after a brief silence.

The gap is expected behavior. That note is a progress update, a short message Claude writes between tool calls for the person following the agent. On the Messages API it is displayed, in beta, by setting `thinking.display` to `"updates"` and sending `thinking-display-updates-2026-08-18`. In a stream, several seconds can normally pass before such an update arrives. Her cancel logic should tolerate a wait of that size, and the app can keep the previous status line on screen until the next thinking block with text comes through.